**How much work do Tasklet's agents actually do in a day?**

Anthropic's Tasklet case study puts the figure at 450,000 agent actions per day, five months after launch. The case study also describes these actions as tool calls, and the total was spread across thousands of customer agents. On the creation side, Tasklet users were making roughly 2,000 new agents each day, automating tasks that ranged from email triage to revenue reconciliation. Tasklet is a startup whose agents run in the cloud on Claude models.